SEP-986, created on 2025-07-16 and now Final, says that Model Context Protocol (MCP) tool names SHOULD NOT contain spaces, commas or other special characters. Its rationale explains that restricting spaces and commas avoids parsing issues and ambiguity. A name such as `get user` goes against this rule, whereas `getUser` follows it. The proposal records the design as accepted, and the current MCP specification holds the authoritative requirements.